While prototyping a recipe-scaling assistant, a developer wants the working model to get a second opinion partway through a task. To keep things simple, she puts `claude-haiku-4-5-20251001` in both model slots, and the Messages API answers with a `400 invalid_request_error` naming the pair.

She is using the advisor tool, a beta feature in which the executor (the top-level `model`) consults an advisor (the `model` inside the tool definition). The two must form a valid pair, and Claude Haiku 4.5 isn't among the advisors that a Claude Haiku 4.5 executor accepts. In general, an advisor must be at least as capable as both the executor and Claude Sonnet 4.6.

The fix is to keep Haiku 4.5 as executor and name another advisor, such as Claude Haiku 5.5 (`claude-haiku-5-5`) or Claude Sonnet 4.6 (`claude-sonnet-4-6`):

```json
{"type": "advisor_20260301", "model": "claude-haiku-5-5"}
```

The snippet shows only the tool's type and model fields.